The prospect-intake skill in Anthropic's Claude for Financial Advisors plugin writes its outputs as markdown files and ends with a question about format. After handing back the files, Claude is told to ask the advisor whether they want the two prospect-facing pieces, the Prospect Summary and the What-to-Expect Memo, converted to .docx or .pdf. It creates neither format unless the advisor asks. The Analyst Handoff stays internal, and markdown is fine for it either way.